**Safari says "No Inspectable Applications" while I'm debugging the Claude Office add-in. Causes?**

The claude-for-msft-365-install plugin's debug command gives two. One is a missing gate 3, the macOS Developer Tools allowlist: on Sonoma and later, Terminal must be toggled on under System Settings → Privacy & Security → Developer Tools. The other is that the Office app wasn't fully quit before you ran the `defaults write` command that sets `OfficeWebAddinDeveloperExtras`. For that second case, the debug command says to kill the app and then relaunch it:

```bash
pkill -f "Microsoft Excel"
```